**Q:** I added my projects to Claude early, then kept working in the Claude Science desktop app for a few more weeks. Those later changes sync over by themselves, don't they?

**A:** They don't. Adding work uploads a copy, and anything you did in the standalone Claude Science app after that point isn't added automatically. To bring the newer work over, add your work again at claude.ai/move-claude-science.

Adding again won't bring it over if you have since shared, upgraded, or archived the project in Claude. If later app work still needs to come across, add it before doing any of those three things. On Team and Enterprise an admin may need to allow adding work, and organizations with HIPAA compliance enabled can't add work after March 31, 2027.